**Where do deleted Claude Docs go? I want to clear out a few and restore them later if anyone complains.**

They don't go anywhere you can retrieve them from. Claude Docs has no trash, and deleting a doc is permanent. After you delete it, everyone you shared it with loses access too, so your plan of restoring on request won't work. Only the owner can delete a doc, which makes this your decision alone for docs you created. If you might want the content again, click "Export" and save a copy, for example as Word (.docx) or Markdown (.md), before you delete.